Claude on Team and Enterprise plans works with what staff give it. That includes text they type or paste and files they upload, such as spreadsheets, PDFs and documents. If connectors are turned on, it also includes what Claude can read from tools like Google Drive or Microsoft 365. Claude can't reach anything that hasn't been connected, and with connectors on it pulls in only what is relevant to the question someone asks.